**Two streamed blocks share one `index`**

A developer storing streamed blocks by `index` sees a `fallback` block arrive at a position that an earlier block already used. This is expected on the Claude API when server-side fallback and the Resumable Messages beta are both active. The earlier block was left unfinished and must be omitted from the assembled result, and the `fallback` block inherits its number. The block to omit can be identified as it closes, because it closes with `incomplete: true`.